The default upstream allowlist of the MCP tunnel proxy on Claude Platform (MCP tunnels are in research preview) decides which addresses the proxy will dial when it connects to an upstream MCP server. It holds only the RFC1918 private ranges: `10.0.0.0/8`, `172.16.0.0/12` and `192.168.0.0/16`. The limit is a defense against SSRF (server-side request forgery). When an upstream hostname resolves to an address outside that set, the proxy logs `IP validation failed: <ip> is not a private address`.